**Q: I think I found a vulnerability in MCP. I heard security issues go to a Core Maintainer, so should I just message one?**

Start with a private advisory instead. In the Model Context Protocol (MCP) project, a vulnerability is reported through a private advisory first.

The path you heard about is real, but it is the maintainer-internal escalation, and it applies once a report exists. On that path a security issue goes first to a Core Maintainer, who is part of the project-wide technical leadership, and second to a Lead Maintainer, who holds the project's founding role. The response time for a security issue is immediate. Your step as the person who found the problem is the private advisory.